Hoping to shrink the bill for a Claude-powered meeting-notes agent, a developer drafts a long paragraph for the system prompt that tells the model to write more tersely. He plans to spend a full round of his eval hill-climb, a rerun of the fixed test set, to see whether it saves money.

When the goal is cost and the candidate change is prompt text, the instruction gets priced first. The calculation is its per-request input tokens × requests per case, set against the predicted saving. Suppose the paragraph is 300 tokens and the agent makes 12 requests per case: that adds 3,600 input tokens to each case. He prices those tokens and compares the amount with what shorter output is predicted to save. Some candidates disqualify on paper at this point, before a round is spent.